Endpoint registration for Claude Managed Agents webhooks is a Console-only task. Open the Console, go to **Manage -> Webhooks**, and set up the endpoint that Anthropic will POST to when a Managed Agents resource changes state. A programmatic endpoint-management API does not exist yet, so endpoints can be neither created nor managed from code for now.